A coffee chain's loyalty app credited one member with the same bonus points twice. The logs show that the server process crashed while the agent's "add points" function was executing, and the function executed again after the restart.

This is how the session tool runner behaves. The runner is the helper in the Python, TypeScript and Go SDKs for Claude Managed Agents that executes custom tools, meaning tools that your application runs and answers with a `user.custom_tool_result` event. A tool that was running when the process died runs again.

Custom tools served by the runner therefore have to be safe to repeat, and that work belongs in the tool's own code. The loyalty function could take the purchase number as an input, record which purchases have already earned a bonus, and return the existing outcome when it sees the same purchase a second time.